A login, a page view and a core action could each qualify a user as "active", and the metrics-review skill in Anthropic's knowledge-work-plugins repository warns that different definitions tell different stories, so the choice needs care. Once a qualifying action is chosen, the number of unique users performing it in a day is DAU, in a week is WAU, and in a month is MAU.